**What is Krea in the Claude marketplace?**

Krea is a plugin listed in the Claude marketplace at claude.com/marketplace/plugins/krea. Its listing summarizes it as "Krea AI skills: generation workflows, marketing creative, product motion, and packaging design." Those four areas describe the creative work the plugin covers. The plugin bundles a Krea connector, which connects to api.krea.ai, with four skills named faceless-video, krea-generate, krea-marketing and krea-motion. Each skill carries a description of the kind of request it is meant for, such as narrated multi-scene videos, ad creative or animated logos. The listing page has an "Add to Claude" button.